A workspace with Enterprise Frontier Safeguards (EFS) on is the Claude Platform workspace that carries Claude API requests for approved customers whose storage bucket the platform holds. A platform here means a company that offers EFS to its own customers. One category of content is barred from this workspace: protected health information must never be sent to it. The rule is stated without exceptions, so Anthropic's approval of a customer's user profile for EFS doesn't lift it, and it covers test requests as much as real traffic.